**Someone on my team said Claude for PowerPoint can work on more than one slide at the same time. True?**

Your teammate is right. Claude for PowerPoint builds several slides at once. The practical result, as Claude's changelog describes it, is that you can get a full deck back sooner. If you ask Claude for PowerPoint for a complete presentation, it can have multiple slides under construction together, which shortens the wait for the finished deck.